**Can Claude suggest how my client should behave when an API throttles it?**

Yes, according to Anthropic's guide "How to integrate APIs seamlessly" (October 27, 2025). The guide says that AI tools like Claude analyze API specifications and suggest appropriate backoff strategies, request queuing patterns and circuit breaker implementations, based on the requirements of your specific API. Backoff means waiting before retrying a request, and a circuit breaker stops calls to a service that keeps failing. As an example of the specificity to expect, the guide says that a team gets "add exponential backoff for 429 responses with jitter to prevent thundering herd" in place of a vague "implement error handling."